**Interleaving in a Claude API before-and-after test**

Interleaving means alternating between the current setup and the changed setup inside one run. A fair latency test on the Claude API interleaves the two over the same tasks. It adds two further conditions: the prompt cache is warm, and the requests come from a client that sees what production sees. The changed setup is never compared with a number from an earlier run, since latency varies with traffic load and time of day.